Support tickets are reaching a help desk technician from customers who installed her company's new meeting app and got a message that a library file could not be found. The app was built with the Zoom Windows Meeting SDK.

For these "Missing DLL" errors, the deployment guide in the Zoom plugin (part of Anthropic's knowledge-work-plugins GitHub repository, based on SDK v6.7.2.26830) gives one cause: the Microsoft Visual C++ (VC++) runtime libraries were not included. The fix is to copy all required runtime DLLs to the app directory.

She can tell the developers that the required set differs among x64, x86 and ARM64. All three sets include files such as `msvcp140.dll`, `vcruntime140.dll`, `vccorlib140.dll` and `concrt140.dll`, while `ucrtbase.dll` is listed only for x64 and x86, and `msvcp140_atomic_wait.dll` only for ARM64.